Project tags, a beta feature on Claude Enterprise plans for reporting project spend by codes like `CC-1042`, are on automatically for eligible organizations, with no setting to turn on. They don't change anything until an Owner creates a tag, which is a reporting category such as `cost_code`. An organization that wants project tags turned off reaches out to its account team.